**Q: I'm new to the Anthropic Terraform provider. After I create an `anthropic_telemetry_destination`, which values can I read back, and is my collector's auth header among them?**

Six attributes are read-only on this resource, which represents an OpenTelemetry destination that receives exported spans. `id` is the destination's unique ID, in the form `tdst_...`. `created_at` is when the destination was created, and `updated_at` is when its configuration or state last changed. `state` says whether it receives deliveries, and `delivery_health` holds the most recent delivery results.

The sixth, `header_names`, lists the names of the registered request headers. You would see that an `authorization` header exists, but not what it holds. Header values, which you set through `headers_wo`, are write-only and are never returned.